A solar-panel layout planner is built from two services. One calls the Claude API, and the other calls Amazon Bedrock through bedrock-runtime. Both should show installers a short note before each roof-data lookup, and the developer needs to know what each request must carry.

The feature is progress updates, the notes that Claude writes between tool calls, shown by setting `thinking.display` to `"updates"` on a supported model such as `claude-opus-5-5`. That value is in beta, so the `thinking-display-updates-2026-08-18` beta goes with every Messages API request that uses it, not just the first of a conversation.

With the Python SDK on the Claude API, pass it to `client.beta.messages.create`:

```python
betas=["thinking-display-updates-2026-08-18"],
```

On Amazon Bedrock (bedrock-runtime), the place is different. The beta belongs in the `anthropic_beta` array of the request body:

```json
"anthropic_beta": ["thinking-display-updates-2026-08-18"]
```